**Refusing to launch outdated Claude Code versions**

Administrators who want old copies of Claude Code to stop at launch set a version floor in managed settings, the settings their organization deploys. Below that floor, Claude Code quits while starting and directs the user to update by the organization's approved method. Sessions that were open beforehand aren't interrupted, because the version is checked only when Claude Code starts. The key is `requiredMinimumVersion`, and it needs Claude Code v2.1.163 or later.